**When a new MCP spec version ships, how long will I be waiting for a top-tier SDK to catch up? I assumed a few months.**

For a Tier 1 SDK, you should not be waiting at all. SEP-1730, the Model Context Protocol (MCP) proposal created on 2025-10-29 that defines SDK tiers, requires a Tier 1 ("fully supported") SDK to implement new protocol features before the new spec version is released. The proposal notes a two-week window between the Release Candidate and the release of the new protocol version.

The same tier also has to be feature complete, which means the SDK passes all conformance tests. These rules reflect the design as accepted, and SEP-1730 does not record changes made after it was finalized.